**Q: I'm writing a switch over deployment run error types for Managed Agents. What goes in the default branch, and what does `unknown_error` tell me?**

`unknown_error` means an unknown or unexpected error caused the run to fail. Among the error types on a deployment run in the Claude API's Managed Agents beta, it is the fallback variant, and it has the usual shape:

```json
"error": {
  "message": "message",
  "type": "unknown_error"
}
```

For the default branch, rely on `message`. A client that does not recognize a new error type can match on `message` alone, and that human-readable string is present on every error object returned by `GET /v1/deployment_runs`. Treat the run as failed either way, since a non-null `error` means `session_id` is null.